Switching an Amazon Bedrock agent from Claude Opus 5.5 to Claude Opus 5.6 takes it off the list of models that can carry on while a slow tool runs. The same is true of a switch to Claude Sonnet 5.6, Fable 5.2, or Mythos 5.2. The models that Amazon Bedrock does support for this are Claude Opus 5.5, Opus 5, and Opus 4.8; Sonnet 5.5 and Sonnet 5; Fable 5.1 and Fable 5; Mythos 5.1 and Mythos 5; and Haiku 5.5. The capability is async tools on the Messages API, and bedrock-runtime's list for it is different.